Lucía maintains an agent that looks up bus timetables on transit websites. Her allowlist compares raw text, so it disagrees with the browser about addresses with no `https://`, with backslashes, or with a capitalized hostname. In the Anthropic Python SDK's browser toolset (`browser_toolset_20260801`), the `url_policy` function that checks each `navigate` should judge the address that the browser will actually open. The SDK's example policy gets closer to that in three steps:

```py
import re
from urllib.parse import urlsplit

with_scheme = url if re.match(r"[a-z][a-z0-9+.-]*:", url, re.I) else f"https://{url}"
parts = urlsplit(with_scheme.replace("\\", "/"))
host = (parts.hostname or "").lower()
```

A missing scheme is treated as `https://`, backslashes become slashes before `urlsplit` runs, and the hostname is lowercased. Lucía needs no `try` block for malformed addresses: a parse error from `urlsplit` raises, and an exception from the policy refuses the navigation. The example still falls short of a production policy.